A self-hosted sandbox is the alternative to Anthropic's cloud sandbox in a Claude Managed Agents (beta) environment, the configuration for where agent sessions run. It puts execution on infrastructure you control, which serves compliance or data-residency requirements. A broader option has a similar name: self-hosted Claude Managed Agents places the whole Managed Agents service on your own infrastructure.